Three fast checks can be run on a Zoom Meeting SDK macOS app before deep debugging. Do the audio, video and share controls respond to the events expected? Does joining or starting a meeting finish once on the target platform, with no stale state? And did initialization and authentication succeed ahead of any attempt to join or start? The Zoom plugin for Claude calls these its quick probes, and they appear in its Meeting SDK macOS 5-Minute Preflight Runbook.